An integration engineer clicks the button for a new conversation in the Deal Desk workshop app and wants the research agent to start with its sandbox, its files and, when she chooses, access to Linear. Deal Desk, built on Claude Managed Agents, handles this in TODO 2, which the starter README calls "the big one." The "New Session" modal POSTs to `app/api/sessions/route.ts`, where she calls `client.beta.sessions.create()`. That call wires up the agent, the sandboxed environment, and the memory and file mounts. The agent reaches Linear via MCP, and the MCP credentials are kept in a vault. She passes the vault only when the modal's MCP toggle is on:

```ts
vault_ids: [ids.vault]
```